A job queue for a newsletter platform stores Claude API requests as JSON. A Go worker unmarshals each one into `anthropic.MessageNewParams` and sends it. Comparing logs, the developer finds that some keys in the stored request never reached the API, and no error was raised.

Parameter types in the Anthropic Go SDK, the ones with `Param` in their names such as `MessageNewParams` or `ToolUnionParam`, are designed for outgoing requests only. They marshal to JSON correctly but don't fully support round-trip deserialization. Unmarshaling into one and marshaling again can silently lose:

- keys that the struct doesn't define
- unknown variants of most unions
- explicit nulls on fields that aren't a `param.Opt[T]`, the type of most optional primitives

To avoid the loss, the worker calls `params.UnmarshalJSON(b)` on the stored bytes `b`, then `param.SetJSON(b, &params)` to attach the raw JSON. `param.SetJSON` requires SDK v1.20.0 or later.